# Code review: a shell script that looks up an RBAC Role

A teammate at a Claude Enterprise organization, the only kind with access to the Claude API's RBAC Roles API, submitted this command to fetch a role with the Get RBAC Role endpoint (RBAC means role-based access control):

```bash
RBAC_ROLE_ID="Project Editor"
curl "https://api.anthropic.com/v1/organizations/rbac_roles/$RBAC_ROLE_ID" \
    -H "Authorization: $ANTHROPIC_API_KEY"
```

**Comment 1: the variable holds a name where an ID belongs.** The endpoint's single path parameter, `rbac_role_id`, is a string containing the role's ID. "Project Editor" is the `display_name` in the endpoint's example response. That same example role has the ID `rbac_role_016J8xVtKpDq3Wy9ZmN2hR4s`, with the prefix `rbac_role_`, along with `"type": "rbac_role"` and a `source` of `{"type": "built_in"}`. Put the `id` value in the path.

**Comment 2: the key should be sent as a Bearer token.** The `Authorization` header needs the word `Bearer` ahead of the API key.

**Comment 3 (not blocking): the version header is absent.** `anthropic-version` is an optional string header on this endpoint, so leaving it out is allowed. The reference example does send it, with the value `2026-10-21`, and the revision below follows that example.

**Comment 4: plan for a 404.** Get RBAC Role defines the code `rbac_role_not_found` with HTTP status 404, delivered in `error.details.error_code`. Whatever consumes this output should check for it.

Suggested revision, using the example ID as a stand-in for a real one:

```bash
RBAC_ROLE_ID="rbac_role_016J8xVtKpDq3Wy9ZmN2hR4s"
curl https://api.anthropic.com/v1/organizations/rbac_roles/$RBAC_ROLE_ID \
    -H 'anthropic-version: 2026-10-21' \
    -H "Authorization: Bearer $ANTHROPIC_API_KEY"
```